Sofia, a plant geneticist, wants a view of how her job could look next year, but Claude's answers feel like anyone's. An exercise in Claude Academy's AI Fluency for Scientists (beta) course, illustrating the "You at the front" role, in which the scientist frames the question, suits her.

First she steps away from Claude for five minutes and writes rough notes on how her job might change over the next year if she used AI well. Then she asks Claude, without showing the notes: "Based on what you know about my work, how might my job change over the next year, if I used AI well? Give me five ideas, one line each." Those ideas are likely sensible and close to what Claude would tell anyone in her field. Finally, in the same chat, she pastes her notes and asks Claude how it would build on them.